AI-powered testing and evaluation of a company's own systems, deeper sentiment analysis and sophisticated content generation were features under exploration when a Claude customer case study on customer experience was written. They formed part of a stated plan to make wider use of Claude and other AI technologies. The company with that plan was Humach, and the product it intended to enhance was its mAI Pilot platform.